Before a constrained product at Specialized Access reaches general availability, it must be penetration tested, and Anthropic must receive the executive summary, the in-scope findings and evidence of remediation. The organization also keeps a written account of reasonably foreseeable ways a Program Model could be misused through the product, such as compromised credentials or use for other than cyber-defensive purposes, and updates it at least annually and before any material change. These two controls, the pen test and the written threat model, come from version 1.0 of the Anthropic Cyber Defender Program Requirements for the Cyber Verification Program, effective November 16, 2026.